Claude Duet's browser boundary keeps whatever a site runs on the browser machine, the cloud virtual machine dedicated to the browser. A site's code and cookies don't reach Claude Duet's memory or the user's connected apps, and none of the agent's commands can read cookies out of the browser. The page's text, screenshots if used, and downloads do come back, because the agent has to read them. For that reason Claude Duet has other checks and also uses the prompt-injection safeguards described in Anthropic's browser-use research.